**A company-wide dashboard can't run on the parent key alone**

Tag breakdowns and project names are the two gaps that a dashboard hits when it uses only a parent organization's key, which reports across child organizations in Claude Platform's beta Usage and Cost Analytics API (header `analytics-usage-cost-2026-08-24`). Tags differ from one organization to the next, so `claude_project` or `claude_apps` tag grouping and filtering return `400`. Get Project Usage and Get Chat Project Usage, where names come from, aren't callable with that key. Filling either gap takes the Analytics API key of each child organization.